**Minimum checklist for validating the JWT Claude Tag sends via Federated agent access?**

Pick a maintained JWT or OIDC (OpenID Connect) library for your language, then confirm that five checks run on each identity token:

1. Signature: ES256, against a key from Anthropic's published key set.
2. Issuer: exactly `https://identity.anthropic.com/agents`.
3. Audience: the value registered for your gateway, cloud provider, or authorization server.
4. Expiry: `exp` hasn't passed, with up to 60 seconds of clock skew allowed.
5. Subject: the token belongs to one of your agents, or at least to your organization.

Library defaults won't cover this list. Most libraries test issuer and audience only once you configure them, and the subject check is yours to write.